The mobile app of a car rental company was built to request one specific version of its damage-report agent. Last week that agent was repaired after a risky session, and the team went through all of its open sessions. Nobody touched the app.

That leaves a gap. When an administrator fixes a Claude Managed Agents agent in response to a risk detection finding, anything that pins the agent's old version has to be updated too. To pin a version means to stay tied to that particular version, and both coordinators and clients can do it.

The team therefore lists every coordinator and every client, including the mobile app, that pins the old version and updates each one. This belongs to the same cleanup step as interrupting running sessions and then updating their tools or archiving them. An archive can't be undone, and it can lose a session's files.